# Questions and Answers: Learning Objectives in Claude Cookbooks

*What is the "learning contract"?*
The phrase comes from the style guide of the cookbook-audit skill in anthropics/claude-cookbooks. Authors are told to list Terminal Learning Objectives (TLOs) and Enabling Learning Objectives (ELOs) upfront and then map them back in the conclusion. According to the guide, this pairing of opening and close creates a learning contract with the user.

*Where do the objectives go, and how are they worded?*
The introduction template places them under "By the end of this cookbook, you'll be able to:". Each follows the pattern [Action verb] [specific capability] [context/constraint]. Three bullets are shown, plus an optional fourth for an advanced outcome. After the list, 1-2 sentences describe how the pattern extends to other use cases.

*What does a poor opening look like?*
The guide's bad introduction announces "In this notebook we will build a research agent" and then lists SDK mechanics: using the `query()` function, setting up a `ClaudeSDKClient`, enabling the WebSearch tool and handling multi-turn conversations. The good introduction instead describes the pain of manually triaging failing GitHub Actions workflows and brings in an agent afterward as the answer.

*How does the conclusion complete the contract?*
It returns to the learning objectives and sends readers on to other readings, links or ideas. The guide's good version recaps the topics covered and suggests ways to apply them in real projects. A one-line "We've demonstrated how…" summary is its bad version, criticized for saying less about applying the lessons to the reader's own context.